# Design note: monitoring the local Microsoft 365 connector

**Goal.** Report how often the local Microsoft 365 connector in Claude Desktop on 3P is used for reads and for writes, and know where to investigate failures. The connector is a server that runs on each user's device and calls Microsoft Graph directly.

**Usage data comes from telemetry.** For each approved tool call, Claude Desktop sends a `builtin_m365_call` event to the organization's OTLP collector under the `service.name` value `claude-desktop`, and the record identifies the user. Because `otlpDesktopLogLevel` defaults to `error`, the deployment must set it to `info` or `debug`. The collector then retains log records whose body is `builtin_m365_call`.

**Writes are classified by tool name.** The `is_write` attribute is a poor counter on its own. A value of `false` means the app confirmed that the tool only reads, while `true` covers everything else and proves nothing. The report therefore compares `m365_tool`, the attribute that holds the tool's name, with the connector's read and search tools, and treats any tool outside that set as a write.

**Content is out of scope.** The event contains neither a tool's arguments nor its result text, regardless of `otlpContentCapture`, so the report is limited to which tool was called, by whom, and with what status.

**Failure details come from the device.** The connector writes its sign-in and Microsoft Graph errors to `mcp-server-office365-builtin.log`, and configuration parsing and connection lifecycle messages appear in `main.log`. Both files are in `~/Library/Logs/Claude-3p/` on macOS, `%LOCALAPPDATA%\Claude-3p\logs\` on Windows, and `~/.config/Claude-3p/logs/` on Linux.